# Postmortem: A Capacity Estimate Built on an Older Tokenizer Ratio

**Summary.** A team planning a move to Claude Fable 5.1 (`claude-fable-5-1` on the Claude API) overestimated how much text its 1M-token context window would hold. The error surfaced during planning review.

**What happened.** The planning sheet dated from an earlier project and assumed 750k words per million tokens. An engineer used it to approve a 700k-word collection of manuals as a single prompt.

**Cause.** About 750k words per 1M tokens describes models that predate the current tokenizer. That tokenizer, the component that divides text into tokens, was introduced with Claude Opus 4.7. With it, a million tokens covers roughly 555k words, or about 2.5M Unicode characters. At that ratio, the 700k-word collection needs around 1.26M tokens.

**Alternative considered.** One reviewer asked whether the newer Fable model would fit the collection. Claude Fable 5.2 has the same 1M context window and 128K max output as Claude Fable 5.1, so it offers no extra room.

**Actions taken.**

1. The sheet now uses 555k words per 1M tokens for models on the current tokenizer.
2. The manuals were split into two sets of about 350k words, or roughly 630k tokens each.
3. The team reopened its model choice. Claude Fable 5.1, released September 1, 2026, is still available but is a legacy model, and Anthropic suggests considering migration to Claude Fable 5.2, the current Fable model.